Reviewing the Business Associate Agreement (BAA), executing it, and turning on HIPAA readiness are steps an organization can complete itself before sending protected health information (PHI) to the Claude API, provided the organization is eligible. All three are done directly in the Claude Console. Enabling the arrangement from Console settings is supported, but that does not make the Console a covered place to handle PHI, because usage through its interface stays outside HIPAA readiness.